**Microsoft Agent Framework and Strands Agents: partial MCP extension support**

Microsoft Agent Framework has partial support for two Model Context Protocol (MCP) extensions, according to the community-maintained Extension Support Matrix: Skills over MCP, for discovering skills and reading their instructions and supporting files, and Tasks, for asynchronous execution of long-running operations. Strands Agents has partial support for OAuth Client Credentials, which provides machine-to-machine auth without interactive user login. Both are listed among frameworks and SDKs. Check the `ext-auth` repository for the latest status of auth extensions.